# Worked example: reading a local session object

Retrieving a local session from the Claude Compliance API produced this 200 response:

```json
{
  "type": "compliance_local_session",
  "id": "clls_eyJ2IjoxLCJvIjoiOWEx…",
  "organization_uuid": "9a1e0000-0000-0000-0000-000000000000",
  "workspace_id": "wrkspc_01SvYKoWVRVHoEbwESNvzYdR",
  "user": {
    "id": "user_01GpKpLmNoPqRsTuVwXyZaBc",
    "email_address": "engineer@example.com"
  },
  "product_surface": "cowork",
  "created_at": "2026-07-09T14:02:11Z",
  "updated_at": "2026-07-09T15:47:33Z"
}
```

**What kind of object is it?** The `type` is `"compliance_local_session"`. Besides the fields shown, a local session object also defines `tags` and `truncated`.

**Where did it run?** The `product_surface` value `cowork` means Cowork in Claude Desktop on the user's machine. A Claude Code session would show `claude_code`, a Claude Science session `claude_science`, and the built-in chat of the Claude in Chrome browser extension `claude_in_chrome`.

**Whose is it?** `organization_uuid` identifies the child organization that the session belongs to. The `wrkspc_` tagged ID shows attribution to a workspace, and the field would be null otherwise. The `user` object is the person authenticated at the time of the session. It and its `id` are always populated, while `email_address` becomes null if the account is deleted or the user is no longer a member of an organization the key may read.

**When did it begin?** `created_at`, an RFC 3339 timestamp in UTC, says that the first retained inference call happened at 14:02:11 on July 9, 2026. That is not necessarily the session's first call ever. If the activity spans the child organization's retention boundary, older calls are no longer reflected, and the value is the earliest remaining call, strictly later than the boundary.